Handing over a bookstore chain's document mirror, a departing developer leaves one note for failed file fetches: "search the event history". His successor finds that this explains some failures and leaves others unexplained.

For a file 404 from the Claude Compliance API, the right move depends on the ID. Follow the first step that matches:

1. **The ID came from a message's `generated_files`:** look up the originating chat with Get chat messages.
2. **It starts with `claude_proj_file_`:** call `GET /v1/compliance/apps/projects/{project_id}/attachments` for the current ID, since each save issues a new one.
3. **It starts with `claude_file_`:** reconcile against recent `claude_file_uploaded` or `claude_file_deleted` activities in the Activity Feed.

In the third case, check for the chat's `claude_chat_deleted` activity too, because files deleted along with a chat have no `claude_file_deleted` activity.